**I'm checking our Claude audit logs for what people did in Cowork sessions and finding nothing. Did I misconfigure logging?**

The absence is expected. Claude's audit logs record a defined set of events, listed in the "Access audit logs" article, and Claude Cowork activity is not one of them. Looking harder through the audit logs won't surface those sessions. If your organization needs transcripts of Claude Cowork sessions, the tool for that is the Compliance API. It is worth making this point in your security review for a Claude Cowork Enterprise deployment, so reviewers know to look to the Compliance API for session transcripts and not to the audit logs.